**Background sessions spawning over and over from a message**

New background sessions starting again and again while a message never arrived was a possible failure in Claude Code before v2.1.299. The trigger was a prompt or reply to a background session whose text was `--bg` or `--background`, which could be read as the command-line flag. The fix in v2.1.299 set a position rule: those tokens counted as the flag only ahead of any bare `--` separator and only when they weren't another flag's value. For ambiguous placements, Claude Code refused to pick an interpretation. Background sessions belong to agent view, which is in research preview.